A firmware team gave its test-planning agent a tool for launching parallel helpers and described it in five words: "Runs subtasks in parallel agents." They wonder where the rules for using it well should go.

In Claude Platform's orchestration mode example, they go in that very description. The mode is a session-level switch for default fan-out, and its Workflow tool's description holds the real behavioral contract, in four parts:

- **Opt-in rule:** use the tool only on an explicit user request or when a system message confirms the mode is on.
- **Standing consent:** that opt-in holds while the mode is on.
- **Granularity guidance:** how to size the fan-out.
- **Quality patterns:** a verification wave, a completeness critic (one agent hunting for what others missed) and multiphase sequencing.

The mode reminders, mid-conversation system messages on supporting models and platforms, only point there.